**For the support walkthrough idea in the Zoom plugin's Unity scenarios, I assume the customer explores the scene alone and participant roles have no bearing on it. Is that how it's described?**

No, the description differs on both points. "Support walkthrough spaces" is one of five Unity scenarios for the Zoom Video SDK in the `video-sdk` skill of the partner-built Zoom plugin for Claude, part of Anthropic's `knowledge-work-plugins` repository. It calls for co-presence, meaning the agent and the customer are together in a guided Unity environment. Roles matter directly as well: the state of the Unity scene is tied to the roles that participants hold in the session.